A developer who wants the code from `https://github.com/org/frontend` to show up at `/workspace/frontend` in a Claude Managed Agents session chooses that location on the repository resource. In Go, the repository address and the GitHub token are typed as bare strings, while the location is passed through `anthropic.String(...)`. The field that receives it is `MountPath`, on the beta struct `anthropic.BetaManagedAgentsGitHubRepositoryResourceParams`.

```go
resource := anthropic.BetaSessionNewParamsResourceUnion{
    OfGitHubRepository: &anthropic.BetaManagedAgentsGitHubRepositoryResourceParams{
        URL:                "https://github.com/org/frontend",
        AuthorizationToken: "ghp_your_github_token",
        MountPath:          anthropic.String("/workspace/frontend"),
    },
}
```